**Q: When a research platform returns a piece with a link, does the pre-meeting skill open the link? And what if no research platform is hooked up?**

It doesn't open the link. In Anthropic's Claude for Financial Advisors plugin, the `pre-meeting` skill says a research piece from a vetted research platform is read with that provider's own tools, never by fetching its `source_url`. It also says a search never carries a client's name, account, holding or anything else that identifies them. With no vetted provider connected, a market topic appears in the prep document as a plain-English discussion point with no outside source. If the advisor asked for articles or research, the skill treats that as a request for a web search, labeled as unvetted.